**Our IAM role is called `anthropic-efs-ingest`. Does that matter for Safety Cases?**

A teammate says any bucket already holding our Sealed Safety Data will take Transcripts and Safety Cases as well. We're on Claude Platform.

**Answer:** The name matters, and your teammate is mistaken. For customer-owned storage in Enterprise Frontier Safeguards (EFS, in beta) on Claude Platform, the names of the roles that give Anthropic access to the bucket tell you what it supports:

- Names beginning with `anthropic-efs-<RoleDigest>-`: the bucket can receive Transcripts and Safety Cases.
- Fixed names, such as your `anthropic-efs-ingest`: the bucket can't.

To receive them, change to a new bucket. Then select the new bucket under both storage settings for the workspace: **Sealed Safety Data storage** and **Safety Case and Transcript storage**.